**WSL environment (Windows)**

WSL is a Windows option in the environment selector of the Claude desktop app's Code tab. It runs the Claude Code session inside a WSL 2 distribution. In that mode, Claude Code, its tools, and git all execute on the Linux side and use native paths. You select it from the first control in the row under the prompt box.